To explain how Anthropic's Security Engineering team protects a software development lifecycle (SDLC) in which AI writes most of the merged code, Anthropic Deputy CISO Jason Clinton wrote a stage-by-stage account of the team's practices. The implementation he describes draws its security design ideas from Zero Trust for Agents, a framework Anthropic had recently published, and the two are meant to be used together. The account is dated July 21, 2026 and is titled "How Anthropic secures its AI-native software development lifecycle."